**An object under my bucket got a delete, yet Event history shows nothing. Was it unlogged?**

*I can see Anthropic assuming roles in CloudTrail, so I figured deletes would be there too.*

**Event history** doesn't cover them. Deletes, reads and writes of objects are Amazon S3 data events, and CloudTrail **Event history** leaves those out, including for a bucket used as customer-owned storage with Enterprise Frontier Safeguards (beta). What it does show, with no setup, is each time Anthropic assumes one of your IAM roles.

To have CloudTrail record object-level activity, turn on data event logging for the bucket. Budget for it first, because AWS charges for that logging.